**Create with Claude** is an option for making a plugin in claude.ai or the Claude desktop app without writing any files. A plugin is a package of skills, commands, and connectors. To use the option, open the your plugins page, select **Add > Create with Claude**, and describe what you need. Claude produces the plugin, and you save it to your account. The result is a plugin built for your own workflow.